A new line of garden tools is arriving, and Patrícia, who maintains the catalog for a home goods store on Bling, has to register the items, sort them and note who supplies them. She asks whether Claude can reach that part of the system.

Bling MCP, the Claude marketplace plugin that lets users access and manage Bling directly in Claude, lists several tools for products:

```
createProduct
getProduct
createProductCategory
createProductGroup
createProductSupplier
```

As the names indicate, `createProduct` and `getProduct` concern creating and retrieving a product, while the other three concern creating a product category, a product group and a product supplier. According to the plugin's listing, users work in natural language without writing code, so Patrícia would describe the catalog task to Claude in ordinary words once her Bling account is connected.